To work out where a Claude Managed Agents (beta) type is imported from in the Anthropic Rust SDK, look at the resource whose method is being called. Types sit in a module named after that resource. Code that calls `client.beta().vaults()` imports from `anthropic::types::beta::vaults`. In the same way, code that builds an agent imports from `anthropic::types::beta::agents`, while environment setup draws on `anthropic::types::beta::environments`.